MMRM (Mixed Model for Repeated Measures) is one of the primary approaches to missing data offered in Section 9.4.10 of Anthropic's clinical-trial-protocol skill (anthropics/healthcare repository). The skill lists it for continuous endpoints with multiple timepoints. MMRM includes all data without imputation and assumes that data are missing at random (MAR). The primary approach is chosen based on the endpoint and design, and the protocol justifies the choice by the expected missingness patterns and the literature.